Resuming a session at an earlier message truncates it, and the discarded range can hold more than the one turn you meant to drop, for example absorbed queued messages or task notifications. On Claude Code v2.1.223 or later, a TypeScript Agent SDK caller can state which turn it intends to discard by giving that turn's prompt UUID, and Claude Code then refuses the resume when anything else falls in the range. The rejection message mentions `--resume-drops-turn`. The option is `resumeDropsTurn`, passed alongside `resumeSessionAt`; the pair is read only by the Agent SDK and by print-mode resumes.

```typescript
query({
  prompt: "Try that step again",
  options: { resume: id, resumeSessionAt: keepUpTo, resumeDropsTurn: turnToDrop },
});
```